**Cache read pricing varies by Claude model**

A prompt cache read on Claude Platform is charged as a percentage of the model's base input price, and that percentage is not the same everywhere:

- **2.5%:** Claude Fable 5.2, Claude Mythos 5.2, Claude Fable 5.1, Claude Mythos 5.1
- **5%:** Claude Opus 5.6, Claude Opus 5.5, Claude Sonnet 5.6, Claude Sonnet 5.5
- **10%:** other models, Claude Haiku 5.5 among them

On Claude Haiku 5.5, 10% of the $0.10 per million token input price (prompts up to 100,000 tokens) is $0.01.